Does a user actually wait on the first request that follows a period of low traffic? That question decides whether a Claude API application should ready its prompt cache in advance, a technique called pre-warming. A yes makes pre-warming a reasonable way to cut latency. For a workload whose first call after a lull runs with no one watching, the technique is not worth adding for speed.